Every alert on a fitness-coaching app's dashboard watches for failed calls to the Claude API, and all of them are green. The on-call engineer treats that as proof that the long coaching instructions are still being reused cheaply between requests.

Error alerts cannot prove that. The reuse comes from prompt caching, and its costliest production failure is silent. Requests go on succeeding, no error appears, nothing announces the problem, and the bill is simply higher.

The only ground truth is the `usage` object on each response. `cache_read_input_tokens` shows tokens served from cache, `cache_creation_input_tokens` shows tokens written to cache at the ~1.25× premium, and `input_tokens` shows uncached tokens at full price. The engineer should monitor those fields next to the error rate, because a successful response says nothing about whether the cache was hit.